An IT administrator named Rosa supports engineers on macOS, Linux and WSL2. Several have asked her to let Claude Code's sandboxed commands talk to local services over Unix sockets, and one suggested a single switch that opens them all.

That switch is `sandbox.network.allowAllUnixSockets`, a Boolean whose default is `false`. Setting it to `true` lets sandboxed commands connect to every Unix socket. The Docker socket is among them, and it can give control of the host.

While the value stays `false`, the sandbox blocks Unix-socket connections in a platform-specific way. On macOS, only the paths listed in `sandbox.network.allowUnixSockets` get through. On Linux and WSL2, the seccomp filter does the blocking and the path list is ignored. Rosa can give her Mac users individual paths, whereas Linux and WSL2 users need the all-sockets key.